**Removing a pending invite from the shell**

From a terminal, one command deletes a pending organization invite in the Claude API. Set the shell variables `INVITE_ID` and `ANTHROPIC_API_KEY` first, then run:

```bash
curl https://api.anthropic.com/v1/organizations/invites/$INVITE_ID -X DELETE -H 'anthropic-version: 2026-10-21' -H "Authorization: Bearer $ANTHROPIC_API_KEY"
```

Authentication travels in the `Authorization: Bearer` header, and the invite's ID ends the URL. The endpoint this command reaches is Delete Invite, part of the beta organization API.